# Effort, not prompt wording, controls thinking on Claude Fable 5.2

Claude Fable 5.2 always uses adaptive thinking in the Messages API: the model determines when and how much to reason, and the effort parameter sets how deeply. The default effort is `high`. For teams coming from Claude Fable 5.1, the effort level affects three things that deserve a second look.

**Whether the model deliberates.** Claude Fable 5.1 usually obeys an instruction like "answer directly without deliberating." Anthropic's testing found that the same kind of instruction did not stop Claude Fable 5.2 from thinking when effort was `medium` or higher. Delete such sentences from the prompt and turn the effort level down instead.

**Whether the answer fits.** The `max_tokens` limit covers thinking tokens as well as visible text. When the limit is small, Claude Fable 5.2 can spend it on a `thinking` block and end with `stop_reason: "max_tokens"` before it writes any text. Either a larger `max_tokens` or a lower effort level addresses this.

**How much work an agent starts.** At the upper end of the scale, at levels such as `xhigh` and `max`, Anthropic observed Claude Fable 5.2 in an agentic coding product launching subagents to review its own output. Claude Fable 5.1 did not do so on the same tasks. The difference matters for spending, since subagents can make up a large share of a session's cost.

An effort level tuned for Claude Fable 5.1 therefore needs to be measured again. Repeat the effort sweep, which compares effort levels on your own evals, and record new baselines for cost and latency. Include the system prompts, skills, and other instructions inherited from earlier models in the review.